**On Claude Platform on AWS, my call to `/v1/compliance/activities` came back with an empty list. Does that mean the Compliance API is disabled?**

No, it means the opposite. Any list in the Activity Feed response, empty or not, tells you the Compliance API is on. When it's off, you get a 400 error with this message:

```
Compliance API is not enabled for this organization
```

The fix for that error is to turn on the **Compliance API** toggle in the Claude Console, wait about 1 minute, and resend the Activity Feed request. As for your empty list, remember that an `anthropic_access` event, recorded when someone at Anthropic views your data, can take up to 2 business days to appear.